**Q: What fields come back for each agent from `anthropic_beta_bedrock_agents`?**

Each entry in the `items` list of the `anthropic_beta_bedrock_agents` data source, from the public-beta Anthropic Terraform provider, has eight attributes, all read-only.

Two identify the agent: `id` is its unique identifier and `name` is its human-readable name. `model` is the model the agent uses, and `resource_arn` is the ARN of the agent itself. `version` is the version number the item shows. The last three are times: `created_at`, `updated_at` and `archived_at`.

This output maps each agent's `id` to its `name`:

```hcl
data "anthropic_beta_bedrock_agents" "all" {}

output "agent_names" {
  value = { for a in data.anthropic_beta_bedrock_agents.all.items : a.id => a.name }
}
```